A nonprofit's volunteer signup site is in Ruby, and its donation newsletter tool is in PHP. One freelancer looks after both and wants each to hold its own connection to a Model Context Protocol (MCP) server and feed the results to Claude without writing converters twice.

Both Anthropic SDKs include client-side MCP helpers, functions that turn MCP types into Claude API types, and each relies on an official MCP library for its language. In Ruby that library is the `mcp` gem:

```bash
bundle add anthropic mcp
```

In PHP it is the official MCP PHP SDK, installed together with the Anthropic SDK and Guzzle 7:

```bash
composer require "anthropic-ai/sdk" "guzzlehttp/guzzle:^7" "mcp/sdk"
```

The Ruby helpers are then called as `Anthropic::Mcp.tools(tools, mcp_client)` and so on, and the PHP ones as `BetaMcp::tools($tools, $mcp)` and so on.